A CFO or finance lead at a venture fund may want to put a plain-language question to Claude and get back exact numbers, with links to the underlying records. Ceviche's Claude marketplace listing says this is the purpose of Ceviche MCP, which opens a team's books in the Ceviche finance operations platform to Claude with read-only access.